**X Content Intelligence: one skill that does everything, right?**

No, it has two. The X Content Intelligence plugin in the Claude marketplace includes a pair of skills, each handling a different part of the work with X (Twitter). One is named `x-insights`, and it scrapes and analyzes X content for insights. The other is named `x-content-generator`, and it produces X content based on community insights and trends. The split follows the plugin's overall purpose: analysis belongs to `x-insights`, while writing belongs to `x-content-generator`. Each skill's description lists its own example requests, such as "analyze tweets" for the first and "write a tweet" for the second.